**The LLM judge in the Claude Cookbook RAG guide**

The LLM judge is the model that scores end-to-end accuracy in the Claude Cookbook guide "Retrieval augmented generation" (RAG), published July 2, 2024. For every test question it compares the answer generated by the RAG pipeline with a reference "correct answer" and decides whether the two match. In the recorded run the judge was Claude 3.5 Sonnet. Its verdict came back as XML: a `<content>` block containing an `<explanation>` of the reasoning and an `<is_correct>` value, either `true` or `false`.

```xml
<content>
<explanation>The Generated Answer is correct. ...</explanation>
<is_correct>true</is_correct>
</content>
```